Some Claude applications need to check or process what Claude returns before the work moves to its next stage. Others need attention held on particular aspects of a bigger job, such as the research for a video separately from its script. Both needs point to the same design: splitting the task into ordered subtasks handled by separate steps, a pattern called a chaining workflow.